**Q: I heard Claude can download memory as files, but I'm on a Team plan and can't find the option. What am I missing?**

The download gives you a .zip of Markdown files. On the web or Claude Desktop, go to Settings > Your Claude and select "Export" next to Export memory. Several conditions hide it. The option doesn't appear if memory is off or if data export is blocked. On Team and Enterprise plans, users see it only when "Allow members to export their own data" is on for their organization, and owners don't see it. Check whether memory is on, whether that organization setting is enabled, and whether you're an owner.